Client-side summarization, meaning your own code condensing or cutting older turns, conflicts with preserved thinking in the Claude API. On models that have the feature, thinking can become invalid when the system prompt, tools or messages ahead of it change. A turn you keep after the cut may be untouched, but the messages it followed are gone, so its thinking fails the prefix check. A request that fails this check can get a 400 error.